The **Connect tokens** section helps identify a research preview MCP tunnel in claude.ai: a tunnel page without it belongs to one, as does a page with a **Beta** badge or **Beta token**. An Owner or Primary Owner reaches the page through **Organization settings > Tunnels**. For such a tunnel, the Claude Enterprise troubleshooting steps apply only on release 3.0.0 or later. On an earlier release, upgrade from research preview or contact your Anthropic account team.